**How do I tell Anthropic what kind of file I'm sending from Ruby? Some of mine are PDFs and some are plain text.**

State the MIME type with the `content_type:` keyword of `Anthropic::FilePart.new`, the Anthropic Ruby SDK wrapper that you pass to `client.files.upload`. Its first argument is the thing being uploaded, and `content_type:` describes it: `"application/pdf"` for a PDF, `"text/plain"` for a text file.

```ruby
require "pathname"

pdf = Anthropic::FilePart.new(Pathname("manual.pdf"), content_type: "application/pdf")
txt = Anthropic::FilePart.new(Pathname("changelog.txt"), content_type: "text/plain")

client.files.upload(file: pdf)
client.files.upload(file: txt)
```

Keep the first argument a `Pathname` for files on disk, since a plain `String` in that position is taken as the contents. The Claude Files API is out of beta; these calls need SDK 1.64.0 or later and no beta header.